An audit committee chair learns that a senior executive falsified a small expense claim. The amount is minor, and a colleague suggests that it hardly matters for the company's control assessment.

The audit-support skill in Anthropic's finance plugin says otherwise. It lists five indicators of a material weakness, meaning a reasonable possibility that a material misstatement will not be prevented or detected on time. The first is identification of fraud by senior management, of any magnitude, so the small amount does not remove the indicator.

The other four are a restatement of previously issued financial statements to correct a material error; the auditor identifying a material misstatement that the company's controls would not have detected; ineffective audit committee oversight of financial reporting; and a deficiency in a pervasive control, either entity-level or an IT general control, that affects multiple processes. The skill does not provide audit or legal advice.